Before connecting the company's business systems to an AI tool, an IT administrator at a small machine shop asks two plain questions: how much will it read, and what can it write?

For Claude for Manufacturing, a plugin in Anthropic's claude-plugins-official repository, the README answers both under the heading "Your data stays yours." The plugin is made of skills, each handling one kind of plant work, such as quoting a job or diagnosing a breakdown. On reading, the README says skills read what they need for the run. On writing, it says they write only what the user approves. If an estimator at the shop asks for help with a quote, the skill reads what that run needs, and a write depends on the estimator's approval.

These are the README's claims for a reference implementation that is not actively maintained or monitored and is provided AS IS, without warranty.